**Q: I'm a product analyst. My understanding is that the Amplitude charts in Claude can be adjusted after they're built, instead of being a fixed result. Have I got that right?**

Yes. Amplitude is one of the interactive connectors that Anthropic announced for Claude on January 26, 2026. Interactive connectors are tools that open inside the conversation through MCP Apps, an extension to the Model Context Protocol. With the Amplitude connector you first build analytics charts directly in Claude. After that you can explore trends and adjust parameters interactively, which Anthropic describes as a way "to uncover hidden insights." Both the building and the later exploration happen in the Claude conversation.